**`environments/cloud.yaml` as a create body**

`environments/cloud.yaml` is an example environment file for `ant apply`, the Managed Agents sync command of Anthropic's `ant` CLI (2.18.0 or later). Its contents are the environment create body, written in YAML. The version below names the environment `summarizer-env`, sets `config.type` to `cloud`, and chooses `limited` networking with `allow_package_managers` set to `true`.

```yaml
name: summarizer-env
config: {type: cloud, networking: {type: limited, allow_package_managers: true}}
```